**Q: Rush order in StockPilot: same supplier scoring as usual?**

No. The `supplier-selection` skill in Anthropic's StockPilot workshop normally ranks suppliers with a weighted score of price, lead time and reliability, but it has an expedite override. The override applies when a separate skill, `reorder-policy`, has flagged the order as **expedite**.

In that case Claude is told to ignore the score and pick the supplier with the lowest `lead_time_days`, subject to one condition: the supplier's `min_order_qty` must be less than or equal to the target order quantity. A faster supplier whose minimum order exceeds the target quantity does not qualify, so the pick goes to the quickest supplier that accepts an order of that size.